**Report generator broke when I allowed longer output**

*My Rust service calls `client.messages().create(params)` and saves the result to a file. It worked with `max_tokens` at 1024. With a far bigger limit I get an error from the Anthropic Rust SDK. What changed?*

The SDK (beta) returns an error for a request with a large `max_tokens` value unless it's streamed. You don't have to process events, though. Open a stream with `accumulate()`, which builds the message, and ask for the finished result:

```rust
let question = MessageParam::user("Write the full quarterly report.");
let params = MessageCreateParams::builder()
    .model(Model::ClaudeOpus5_6)
    .max_tokens(64_000)
    .messages([question])
    .build();
let stream = client.messages().create_stream(params).accumulate().await?;
let message = stream.final_message().await?;
```

Your file-saving code then works from `message`.